The models overview page gives two numbers for each Claude model that determine an app's input token limit, the maximum request size the app will agree to send to the Claude API. The first is the context window, which is the most tokens the model can take in one request, including Claude's answer. The second is the price for each million input tokens. The app compares the result of `client.messages.count_tokens()` with the limit chosen from these two numbers.